**Detecting changes to a memory without fetching its text**

To find out whether a memory (a text document in a memory store) has changed, a client of the Claude API on Amazon Bedrock does not need the text itself. It can call the beta Retrieve a Memory endpoint with the basic view, which leaves `content` as `null`:

```
GET /anthropic/v1/memory_stores/{memory_store_id}/memories/{memory_id}?view=basic
```

The returned `BetaManagedAgentsMemory` object still has two values to compare with earlier ones, since they are always set: `content_size_bytes` and `content_sha256`.